A community garden association drafts long replies to members with Claude, and its voice has always been neighborly. After the switch to Claude Sonnet 5, a volunteer remarks that the letters sound different, though the style prompt is untouched.

A shift in long-form prose style can come with any new model, Claude Sonnet 5 included. Products that depend on a particular voice should test their style prompts again against the new baseline and adjust them. Where the voice is meant to be warmer or more conversational, this addition helps:

```text
Use a warm, collaborative tone. Acknowledge the user's framing before answering.
```

The developer can generate a batch of letters with and without those sentences and compare them with past mailings. Tone has to be guided through the system prompt, since Claude Sonnet 5 rejects `temperature`, `top_p` and `top_k` with a 400 error.